Starting fresh avoids the problem that client-written summaries cause for thinking. On Claude Fable 5.1, thinking in turns retained after your own summary fails validation, but only because those turns are resent. Leave all of them out, put your summary and the new instruction into a single user message, and no old thinking reaches the model. Whatever thinking comes later in that conversation is valid under preserved thinking, the Claude feature that checks thinking blocks against the conversation that produced them.